**Keying a credential history in the Activity Feed**

To build a timeline for one Claude Tag Bundle credential, match its `id` against `credential_id` on the `ccr_agent_proxy_credential_created`, `ccr_agent_proxy_credential_updated` and `ccr_agent_proxy_credential_deleted` events. A secret replaced outside the Claude Tag API (beta, Claude Enterprise only) needs one more step. On `ccr_agent_proxy_credential_rotated`, `credential_id` gives the `id` after the replacement, while the earlier `id` is stored in `previous_credential_id`.